**My CLAUDE.md and skill files keep growing. Does Long Session have anything that tells me which ones are too big?**

It does. The Long Session plugin on the Claude marketplace includes a component called `budget`, which checks CLAUDE.md, rules, skills and other configured files against their size budgets. For any file that is over its budget, `budget` suggests how to trim it. The check therefore reaches beyond CLAUDE.md: rules, skills and other files that have been configured are measured too. Alongside `budget`, Long Session includes `handoff`, which writes a document for continuing work in a fresh Claude Code session.